**Four kinds of oversight: a short glossary of Claude Compliance API integrations**

The Claude Compliance API is offered to Claude Enterprise plans and Claude Platform customers, and security vendors build on it so that teams can watch Claude activity in tools they already run. The terms below describe what an integration does, each with one vendor as its example.

**Real-time policy enforcement.** Policies are applied to Claude interactions in real time. Cato AI Security, from Cato Networks, secures, governs, and audits all Claude interactions. It enforces real-time policies, prevents data leakage, and maintains compliance visibility.

**Intent-aware monitoring.** The tool looks at what a person is trying to do in a conversation. Dash Security monitors Claude Enterprise conversations in real time and enforces policy on them, detecting sensitive-data exposure, prompt injection, and risky behavior. Because it extracts conversational intent, it can separate real threats from false positives and benign activity.

**Agentless visibility.** Cloudflare's integration is a CASB (cloud access security broker) integration. It gives security teams an agentless view of posture, data, and compliance risks across their organization's use of Claude.

**Usage monitoring.** Daylight Security watches how Claude is used in an organization, for security investigations and for compliance purposes.

The product you run limits what any of these tools can obtain through the API. Claude Enterprise supplies conversation content along with activity feed events. The Claude Platform supplies activity feed events only, without prompts or model responses.